**Avoiding hand-written JSON Schema for MCP App tools**

Developers who would rather not write JSON Schema for the tools in their MCP App can define each tool's input with a schema library that implements Standard Schema with JSON Schema output. These tools, called app tools, let Claude change what the app displays while a user has it open. The view's script, which runs the rendered UI, makes one registration call for every tool. That call is `app.registerTool`, available in the MCP Apps SDK package `@modelcontextprotocol/ext-apps` from version 1.7.0.